**As far as I remember, `UserPromptSubmit` only sees the prompt text, so a hook can't tell that an image was attached. Is that still the case?**

That no longer holds from Claude Code v2.1.348 on. In the TypeScript Agent SDK, `UserPromptSubmitHookInput` carries the `prompt` string, an optional `session_title` and an optional `attachments` array. Every attachment has a `type` of `"image"` or `"document"`, and may also have `media_type` and `file_path`. Because the SDK's patch number tracks the Claude Code version it bundles, `attachments` calls for an SDK release with patch number 348 or higher.

```typescript
function listImages(input: UserPromptSubmitHookInput) {
  for (const item of input.attachments ?? []) {
    if (item.type === "image") console.log(item.media_type, item.file_path);
  }
}
```